**Choosing how widely server evaluation applies in Claude Managed Agents**

A developer who wants the server to evaluate tool calls can choose the breadth: an entire toolset through `default_config`, an individual tool through a `configs` entry, or a custom tool that the application runs itself. The built-in `agent_toolset_20260401` and `mcp_toolset`, which exposes an MCP server's tools, both support it. For MCP the cost is that third-party calls can go out unreviewed. In every location the setting is the `auto` policy, shown here in a `configs` entry for one tool:

```json
{ "name": "edit", "permission_policy": { "type": "auto" } }
```